A researcher at a nonprofit plans to have Claude browse many unfamiliar websites on her laptop. She worries that a page could contain text written to trick an AI into doing something she never asked for.

That risk is called prompt injection. Anthropic says it built computer use in Claude Cowork and Claude Code, the feature that lets Claude control the browser, mouse, keyboard and screen, with safeguards that minimize risk, prompt injection included. One safeguard works inside the model. While Claude is using the computer, Anthropic's system automatically scans activations within the model to detect such activity. The scanning is automatic while Claude operates her computer. Anthropic's claim is that the safeguards minimize risk, and it also notes that threats are constantly evolving while it continues to improve them.